Priya maintains a build script that puts her company's digital signature on every executable and library in the output folder. Now that the product embeds Zoom meetings, she asks which files the script has to leave alone.

For the Zoom Meeting SDK on Windows, there are eight. The deployment guide in the partner-built Zoom plugin of Anthropic's knowledge-work-plugins repository calls them protected files: they cannot be re-signed, and they cannot have new digital signatures added.

```
CptControl.exe
CptHost.exe
CptInstall.exe
CptService.exe
CptShare.dll
zzhost.dll
zzplugin.dll
aomhost64.exe
```

Five are executables and three are DLLs. Signing them again leads to Error 105035 and fatal errors, so Priya's script should skip exactly these names during build and deployment.